**When your Go signatures name a removed enum type**

A function parameter, struct field, or variable typed with a one-value enum needs a new type after the upgrade to Claude Go SDK v2, because those enum types are gone for API version `2026-10-21`. Use whatever type the SDK field has now, taken from the `shared/constant` package. For the type of a beta Managed Agents agent message, that is `constant.AgentMessage`. To obtain a value for it, call `constant.ValueOf[constant.AgentMessage]()`.